A team has built an agent on the Claude API that translates a large video game script over several days. Each morning it starts a fresh session and spends a long stretch rereading files to work out where it stopped.

For Claude agents that span multiple sessions, the fix lies in the state artifacts, the records an agent leaves behind about its work. These should be designed so that context recovery is fast when a new session begins. In this project, that could mean a short note of finished chapters, chosen character names and the next step, which a new session reads first. The memory tool's multisession pattern on Claude Platform walks through one concrete approach. Compact records also suit how context windows behave: accuracy and recall degrade as token count grows, an effect called context rot.